**Keep the tool list intact until the consultation finishes**

An agent loop that rebuilds its tool list for every Claude API request can hit a 400 if it leaves out a tool that still has work outstanding. This applies to the beta advisor tool (`advisor-tool-2026-03-01`), the server-side tool for consulting a second model. When one of its calls is pending, after `pause_turn` or with `tool_use` in the same turn, the API rejects any request whose `tools` omits the advisor. The continuing request therefore needs the advisor definition in place.